**The `pptx` skill in a beta Messages request (Python SDK)**

`pptx` is the `skill_id` of the Anthropic-managed skill that creates PowerPoint presentations. The Claude Cookbook Skills tutorial (October 14, 2025) loads it through the `container` argument of `client.beta.messages.create`, where `MODEL` defaults to `claude-sonnet-4-6`:

```python
pptx_response = client.beta.messages.create(
    model=MODEL,
    max_tokens=4096,
    container={"skills": [{"type": "anthropic", "skill_id": "pptx", "version": "latest"}]},
    tools=[{"type": "code_execution_20250825", "name": "code_execution"}],
    messages=[{"role": "user", "content": "Create an executive summary presentation with 3 slides about Q3 results"}],
    betas=["code-execution-2025-08-25", "files-api-2025-04-14", "skills-2025-10-02"],
)
```

The `code_execution_20250825` tool and the three betas match those of an Excel request made with the `xlsx` skill. Only the prompt and the `skill_id` differ.